**A `lines_of_text` array with no ending**

Picture a `make_file` tool on the Claude Messages API whose streamed `lines_of_text` array stops in the middle of a line, with no closing quote or bracket. One possible cause is that the response ran out of output tokens partway through the parameter. The application can either repeat the request with a larger token limit or fix up the partial input itself. To learn whether truncation is the cause, it reads the response's stop reason. The value that indicates this cutoff is `max_tokens`, which is also the name of the request parameter to raise.